**What a client can see of a dynamic workflow in Claude Managed Agents**

In Claude Managed Agents (beta, header `managed-agents-2026-04-01`), an agent with dynamic workflows can write a workflow and start a workflow run, which moves through phases and gives work to threads. A thread is a context-isolated event stream with its own history, and all of a session's threads share one container.

The workflow that the agent wrote is not something a client can download. The API returns it on no event stream and from no endpoint. What the API does expose is the workflow's visible effects, in three places.

The first is the `workflow_run.created` event. It holds the name and description of the run, along with the name and description of each phase. Names in this event are cut to 64 characters, so a long phase name arrives shortened.

The second is the thread's `agent`. When the workflow itself defined the agent that a thread runs, the `system` field on that thread's `agent` holds the system prompt the workflow wrote for it.

The third is the thread's own stream. The first input that the workflow handed a thread appears there as an `agent.thread_message_received` event, so a client reads it per thread.

None of these three reads costs a paid turn. Taken together, they tell a developer how the run divided its work and what each thread was told at the start. That is a useful picture of the run, although it is still a picture assembled from outputs rather than the text of the workflow.